**Q: We prototyped rubric-graded agent sessions on the Claude API and may move to Claude Platform on AWS. Will the feature be missing or at an earlier stage there?**

Neither. The feature you prototyped is outcomes, part of Claude Managed Agents, where a grader checks the agent's work against your rubric and the agent revises. It is available on Claude Platform on AWS with beta status, which is the status it has on the Claude API. Claude Models on Google Cloud (Anthropic managed) offers it as beta too.

No platform among the three is ahead of the others in status: outcomes are beta on each one and on every model. The required beta header is `managed-agents-2026-04-01`.